**Which providers can the Claude apps gateway route to? Bedrock only?**

Amazon Bedrock is one of six. The Claude apps gateway, Anthropic's self-hosted gateway for Claude Code, forwards inference to these upstreams, meaning the providers behind it:

- Amazon Bedrock
- Claude Platform on AWS
- Claude Models on Google Cloud (Anthropic managed)
- Google Cloud's Agent Platform
- Microsoft Foundry
- The Anthropic API

Forwarding comes with per-upstream model translation and failover. Three kinds of upstream carry a gateway version requirement: Amazon Bedrock Mantle, Claude Platform on AWS, and Claude Models on Google Cloud (Anthropic managed). Check that your gateway meets the requirement before you add any of those three.